**Verification failed** is shown in Claude Platform's Verification Portal for a cloud account that has not been linked yet. It can apply to an AWS account, a Google Cloud project or an Azure subscription. To act on it, go to the **Linked accounts** page, open the account in question, and click **Retry verification**.